While updating his company's internal troubleshooting wiki, Gus finds an entry for an error beginning `Claude Code didn't send your claude.ai login`. Recent tickets never quote those words, and he wonders whether the problem went away.

The wording changed. Before v2.1.315, a refused prompt or file upload in Claude Code printed that one message. The same refusal is now reported with one of three messages:

```text
Your organization's settings need an update. Ask your administrator to fix the API key helper configuration.
Couldn't load your organization's settings. Check your connection, then restart Claude Code.
Restart Claude Code to finish signing in.
```

All three mean Claude Code refused the request and didn't send the claude.ai login. Gus labels the old text as applying before v2.1.315 and adds the three current messages.